**Q: We export Claude Code telemetry with OpenTelemetry. How do I match a tool decision to the result of the same call, and can I see how large the tool inputs are?**

Claude Code 2.1.119, released April 23, 2026, added the fields you need. The OpenTelemetry `tool_result` and `tool_decision` events both gained `tool_use_id`, which gives the two event types an identifier in common.

For size, the same release added `tool_input_size_bytes`. That field went on `tool_result` only, so query it there and not on `tool_decision`. Events sent by installations older than 2.1.119 lack these fields, which matters if your team runs a mix of Claude Code versions.